**Q: Our Windows setup pointed the Python Agent SDK at `claude.cmd` for ages with no trouble. After upgrading it refuses. The SDK supports batch scripts, doesn't it?**

It used to launch them, but that changed. Before `claude-agent-sdk` 0.2.124, the Python Claude Agent SDK spawned batch scripts through `cmd.exe` with no check. From that version on, a CLI path ending up at a `.bat` or `.cmd` file fails with a `CLIConnectionError` reading `Refusing to execute batch script`.

The check is intentional hardening, because `cmd.exe` re-parses the command line and an argument value can execute injected commands. Update your setup by pointing `cli_path` in `ClaudeAgentOptions` at a native `claude.exe`, or remove the option so the SDK can use a bundled or native one.